**Q:** Our computers finished migrating Claude Desktop to Claude Enterprise last month, before Anthropic enabled memory migration for us. I figure we missed the window and the old memory is stuck. Is that so?

**A:** You haven't missed it. If Anthropic turns on memory migration for your organization after a computer has already migrated, Claude still copies the memory from Claude (third-party), the app on your cloud provider, on that computer. The condition is that `importThirdPartyHistoryIntoOrgUUID` is still deployed there, since the copy runs only on computers that have the key. Users aren't asked before the copy runs. Your Anthropic account team can confirm whether memory migration is on for your organization.